Five hundred US dollars travels through the Claude Enterprise Spend Limits API as the string `"50000"`, not as the number 500. Every monetary value is text, counted in the smallest unit of the organization's billing currency, which for USD means cents. Running spend can be finer than a whole cent, so values like `"41280.125"` occur in `period_to_date_spend`. To present dollars, use a decimal parser and divide by 100; binary floating-point should be avoided for large values. This format, used for `amount` as well, is called minor units.